**Q: I mostly care about the market and customer side of a target. How does Anthropic's dd-checklist skill handle that part of diligence?**

Those questions fall under Commercial Due Diligence, one of the workstreams in `dd-checklist`, a skill in the private-equity plugin of the anthropics/financial-services repository. It has six items.

On the market, the checklist covers market size and growth (TAM/SAM/SOM, the total addressable, serviceable addressable and serviceable obtainable market) as well as competitive positioning and market share. On customers, it calls for an analysis of concentration, retention and NPS (net promoter score), and it lists pricing power and contract structure as a separate item. The last two items concern selling: sales pipeline and backlog, and go-to-market effectiveness.